# Questions new engineers ask about the computer use loop

The answers below concern Claude's computer use toolset, `computer_toolset_20260801`, on the Messages API with a supported model such as `claude-opus-5-6`. Your application runs the desktop actions that Claude requests in `tool_use` blocks.

**Does the end user have to reply after every action?**
No. The agent loop cycles without user input. Your code executes the calls and reports back, and Claude evaluates the results. A further `stop_reason` of `tool_use` means more actions are wanted. A text response to the user means Claude regards the task as complete.

**Why do results go in a `user` message, then?**
That is how the application continues the conversation. The new `user` message carries one `tool_result` for every `tool_use` block, paired through `tool_use_id` and labeled `"toolset_name": "computer"`.

**Can I send each result in its own message?**
Keep them together. All results for a turn belong in that one next `user` message.

**Must every result include a picture of the screen?**
Just two actions need an image: `screenshot` and `zoom`. A PNG can be returned in this form:

```json
{
  "type": "image",
  "source": { "type": "base64", "media_type": "image/png", "data": "iVBORw0KGgo..." }
}
```

Clicks, typing and the remaining actions are satisfied by a short acknowledgment like `OK`. For `cursor_position`, the text contains the coordinates.

**If the loop is unattended, when can a person step in?**
An application may ask a human to confirm consequential actions. That check belongs before each individual `tool_use` block runs. Claude can return several actions in one response, known as a batch action, so a single turn may be enough to carry a multistep action all the way through.